`agents.create()` is the SDK call in Claude Managed Agents that creates a persisted agent configuration and returns its ID. It is a setup step, run once. The returned `agent_id` gets stored somewhere durable, such as a config file, an environment variable or a secrets manager, and each later run loads that ID and passes it to `sessions.create()`. The call belongs in a setup script or behind a guard like Python's `if agent_id is None:`, and it stays out of the top of the hot path.